Sofia runs a boutique travel agency and fears one thing about automation: a payment or a customer email going out before she has seen it. She assumes Claude will always pause first.

With the Claude for Small Business plugin, that assumption needs checking. The plugin's skills tell Claude to get approval before it sends, posts or pays. However, her permission settings and what she allows each connected tool to do also decide when Claude has to stop and ask. Some settings let Claude go ahead without asking, and one of them may be her default.

For anything that involves money or customers, Sofia should check both the permission settings and each tool's allowed actions, set Claude to ask her first, and read every action before approving it.